An IT technician is asked to help staff connect their coding assistants to the company chat. He assumes he will have to run a server for it and starts looking for a spare machine.

No such machine is needed for the Slack plugin, which is remote-server only. Its configuration connects to Slack's hosted MCP server, the service that gives agents their Slack search, messaging, canvas and user profile capabilities. Both the Claude Code and the Cursor configurations point to the same address, `https://mcp.slack.com/mcp`.

A local installation of the server is not required, and it is not supported either. For Claude Code, users clone the plugin's repository to their machines, and that repository contains the configuration for reaching the hosted server. The Slack workspace administrator still has to approve MCP integration before anyone can use the feature.